The `allowed_inference_geos` check runs at three moments for a Claude Managed Agents (beta) agent that has an `inference_geo` pin: when the pin is set, when a session is created from the agent, and on every turn of that session. The list belongs to the workspace. Should it change so that the pinned geo is no longer allowed, the agent can't start new sessions, and its running sessions refuse further turns. A pin that was allowed when it was set gets no exemption, since workspaces rely on these checks for compliance and data residency.